**Q: Writing my first Claude Skill. Where do the name and description go, and how long can they be?**

A Claude Skill is a directory organized around a file called `SKILL.md`, plus any supporting files. The name and description are the Skill's metadata, and they belong in the YAML frontmatter of `SKILL.md`, the block of YAML at the start of the file.

There are two limits:

- Name: 64 characters
- Description: 1024 characters

That frontmatter is the only part of the Skill that Claude sees initially. The full contents, including helper scripts and resources, are loaded only once the Skill is relevant to the task.